**Organization-scoped keys and workspaces in the Anthropic C# SDK**

*Our admin gave my C# service a service account key scoped to the whole organization. I figured the key alone is all the Claude API needs. Is there anything else to send?*

Yes, one more thing. When your API key is a personal key or a service account key scoped to the organization, the request also has to carry a workspace ID. Put it in the `anthropic-workspace-id` request header.

So for your service, the key is the credential and the `anthropic-workspace-id` header names the workspace. The Anthropic C# SDK has a per-request option for selecting a workspace. The condition to check is the key's type and scope: this rule concerns personal and service account keys with organization scope.